A web developer is asked by a client to set up the recording of visitor sessions on a booking site so that Claude can analyze them. Before touching the code, she wants to know where the data comes from and what gets captured.

The Claude marketplace listing for Anry, a plugin by Flowganise Pty Ltd, describes the arrangement. Anry reads sessions recorded on the user's own site by a tag that the user installs. The user is the one who discloses that tag to visitors. According to the listing, form inputs are masked inside the browser, and a browser that sends Global Privacy Control is not recorded.

For the developer this means two jobs: installing the tag on the client's site and making sure visitors are told about it. The masking and the Global Privacy Control exclusion are behaviors that the listing attributes to Anry.